**Checking which version of a skill was loaded**

To confirm exactly which skill version a Claude Messages API request ran with, look at the response, which reports the resolved version for every skill loaded in the request's container. The value is a string between 1 and 64 characters long, and in the case of a custom skill it is a skill version ID. Alongside it are the skill's `skill_id` and a `type` that marks the skill as `"custom"` or `"anthropic"`. The field is called `version`, and it appears on each item of the `skills` array inside the `Message` object's `container`.